Claude Sonnet 4.5 has a different recommended replacement from the Sonnet models retired before it. On September 30, 2026, Anthropic notified developers that the model would retire on the Claude API and named `claude-sonnet-5-6` as the successor to `claude-sonnet-4-5-20250929`. The retirement took place on November 30, 2026 on Anthropic-operated platforms. For Claude Sonnet 4, Claude Sonnet 3.7, both Claude Sonnet 3.5 versions and Claude Sonnet 3, the recommendation is `claude-sonnet-5-5`. The Claude Sonnet 5.6 migration guide covers the move from Claude Sonnet 4.5.